**Design note: OAuth for a remote MCP server used as a Claude custom connector**

This note covers a remote MCP (Model Context Protocol) server that people will add to Claude as a custom connector with the "OAuth" sign-in method. Four points affect what the server does and what its setup instructions should say.

**Client identity.** The person adding the connector picks how Claude identifies itself to the server, from "Claude's OAuth client (CIMD)," "Automatic registration (DCR)," and "Your own OAuth client." People are meant to select "Your own OAuth client" only when the server's documentation says that a self-registered client is required, so the documentation should state this plainly if it applies.

**Self-registered clients.** In that case the person enters the client ID in Claude, along with the client secret if the server issued one. The client must have this redirect URL registered:

```
https://claude.ai/api/mcp/auth_callback
```

**Staying signed in.** The authorization server has to issue refresh tokens if people are to remain signed in. Claude asks for the `offline_access` scope when the authorization server's metadata lists it in `scopes_supported`, so a server that uses this scope should advertise it there.

**Tools that need no account.** Where a server mixes such tools with ones that need an account, the instructions can mention "Sign in when needed." The person adding the connector finds it in the three-dot menu under Other options, and turning it on lets the tools that need no account work immediately.